On a small game studio's tools team, Kofi has a TypeScript agent that fixes failing unit tests. It reruns the test suite dozens of times, and he confirms each run by hand. Approving the whole shell feels too broad.

The fit is a scoped allow rule in the Claude Agent SDK, written as a tool name followed by a pattern in parentheses:

```typescript
const options = {
  allowedTools: ["Bash(npm test *)"]
};
```

Calls that match `npm test *` are auto-approved. The rule says nothing about the rest of the shell: other `Bash` calls that need approval fall through to the permission mode, the session's global setting for tool use. A bare `Bash` entry would instead auto-approve most calls to the tool. In Python the same string goes in `allowed_tools`.